The `content` array of a computer use response (`computer_toolset_20260801`, Messages API) can combine a `text` block with several member `tool_use` blocks, each requesting one desktop action. This example comes from `claude-opus-5-6`, partway through a task and after it has received a screenshot of the desktop:

```json
[
  {"type": "text", "text": "I'll open the web browser to find a picture of a cat."},
  {"type": "tool_use", "id": "toolu_01WkoTUvSHDzTBu2xnGk8Ep8", "name": "left_click", "toolset_name": "computer", "input": {"coordinate": [512, 742]}},
  {"type": "tool_use", "id": "toolu_017nJn3RgSCkTMwuZDb4uUov", "name": "screenshot", "toolset_name": "computer", "input": {}}
]
```

Both action blocks are marked `"toolset_name": "computer"`.